**Our inventory accounts have names like "Digital Assets - Bitcoin". Does the TRES Finance ERP rule skill treat that as a sign we're tracking by asset?**

Yes. After reading the cost basis mode, the `tres-erp-rule-suggestions` skill has Claude cross-check it against the chart of accounts, the organization's list of accounting accounts. Inventory accounts named after assets, and "Digital Assets - Bitcoin" is the skill's own example, confirm `by_asset` mode, in which inventory is tracked per asset across the whole organization. Inventory accounts named after wallets, such as "Wallet 21 - Digital Assets", confirm `by_wallet` mode instead, in which inventory is tracked per wallet.